Suppose a reporting script for a Claude Enterprise (claude.ai) organization has to read members, invites, groups, group members and custom roles, and never changes anything. One scope on its Enterprise Admin API key opens all the user management `GET` endpoints for those five resources. That scope is `read:org_audit`, and it is read-only.